While reviewing a pull request for a theatre's rehearsal-scheduling bot, a developer finds a vague code comment: "the remember-between-chats feature has its own data terms." She wants the comment to state which requests those terms cover and what they are.

The bot uses Claude's memory tool, which stores and retrieves files across conversations so that cast availability isn't asked for twice. Its data handling terms name one applicable endpoint: `/v1/messages`, the Messages API, used with the `memory` tool. For that combination, zero data retention (ZDR) status is eligible, with restrictions for the models designated as Covered Models, and HIPAA status is eligible.

She suggests this wording: "`/v1/messages` with the `memory` tool: ZDR eligible (restrictions apply to Covered Models), HIPAA eligible." She adds that memory storage is client-side, so the theatre's application controls how long the files are kept.